**Design note: a small `say` helper for Managed Agents sessions in Go**

Our Go service talks to Claude Managed Agents sessions through events. A session is started from an existing agent, and an event is one item sent to it or received from it. This note records how we wrap outgoing text with the Anthropic Go SDK's `client.Beta` namespace.

*The entry point.* Outgoing events go through `client.Beta.Sessions.Events.Send`, which takes the context, the session ID and an `anthropic.BetaSessionEventSendParams`. The `Events` field is a slice of `anthropic.BetaManagedAgentsEventParamsUnion`, a union type in which one `Of...` field selects the kind of event.

*Why a helper.* A text message nests two unions. The outer one uses `OfUserMessage`, and each entry in its `Content` slice uses `OfText`. We write that nesting once:

```go
say := func(text string) error {
    _, err := client.Beta.Sessions.Events.Send(ctx, session.ID, anthropic.BetaSessionEventSendParams{
        Events: []anthropic.BetaManagedAgentsEventParamsUnion{{
            OfUserMessage: &anthropic.BetaManagedAgentsUserMessageEventParams{
                Content: []anthropic.BetaManagedAgentsUserMessageEventParamsContentUnion{{
                    OfText: &anthropic.BetaManagedAgentsTextBlockParam{Text: text},
                }},
            },
        }},
    })
    return err
}
```

*The ordering rule.* The helper only sends. Output is read from the session's server-sent events (SSE) stream, which delivers nothing that happened before it was opened. Callers therefore follow the stream-first pattern and subscribe ahead of the message:

```go
stream := client.Beta.Sessions.Events.StreamEvents(ctx, session.ID, anthropic.BetaSessionEventStreamParams{})
defer stream.Close()

if err := say("Review the auth module"); err != nil {
    panic(err)
}
```

With the two steps reversed, any event produced between the send and the opening of the stream never reaches that stream. After the send, callers loop on `stream.Next()` and read each event with `stream.Current()`.